# Three properties of an unattended agent

An agent that runs from cron has nobody watching it. The Claude Cookbook's scheduled repository reviewer, written with the Python Claude Agent SDK, shows three properties that such an agent needs: it is bounded, it proves its memory, and it reports in a form a program can read.

## Bounded behavior

Four options set the limits. `tools` decides which tools exist for the agent, and `allowed_tools` decides which of them run without a prompt. `max_turns` caps the agent loop, while `max_budget_usd` caps the spend. With all four chosen, a scheduled run can misbehave only inside limits that its owner picked.

## Proven continuity

An agent that resumes its previous session remembers what it already found. The reviewer demonstrates this on every run by repeating the prior run's findings in its reply. A broken resume therefore appears in the log the moment it happens, on a line that begins with `RESUME-LINK-BROKEN`.

## Output for a scheduler

The audience of an unattended review is a program, so its output consists of exit codes and fixed lines that a scheduler can grep. The reviewer's script, `scheduled_review.py`, provides three signals:

- A verdict line, `VERDICT: ok` or `VERDICT: concerns`, answers for the repository.
- A completion line, `REVIEW-RUN-COMPLETE: cold` or `REVIEW-RUN-COMPLETE: resumed`, prints only after a successful run.
- A non-zero exit code marks every failure.

Each marker begins its own line, so searches are anchored at the start:

```bash
grep '^VERDICT: concerns' /srv/reviewer/review.log
grep '^RESUME-LINK-BROKEN' /srv/reviewer/review.log
```